**Server-side auto mode checks with experimental betas disabled**

Behind an LLM gateway, Claude Code 2.1.319 made it possible to have the server check auto mode's calls while `CLAUDE_CODE_DISABLE_EXPERIMENTAL_BETAS` stays set. Where that variable comes from matters. When it is set by managed settings, the switch for the server-side check has to be set in managed settings as well. That switch is the variable `CLAUDE_CODE_AUTO_MODE_SERVER` with the value `1`, written `CLAUDE_CODE_AUTO_MODE_SERVER=1`.